**`format=full` looks like optional noise in the metadata URL. Can I trim it when fetching a token for Claude API federation?**

Keep it. In Workload Identity Federation (WIF) from Google Cloud to the Claude API, `format=full` is what makes the metadata server's identity token carry the `email` claim. Your Anthropic federation rule should match on `email` along with `sub`, so the token has to contain it. The query string should read `audience=https://api.anthropic.com&format=full`.

If you fetch the token with the gcloud CLI, the command includes an email flag:

```bash
gcloud auth print-identity-token \
  --audiences="https://api.anthropic.com" \
  --include-email
```

On GKE with Workload Identity, `format=full` has a second benefit: the token also gains `google.compute_engine` claims such as `google.compute_engine.project_id`.